A `bearer` credential adds headers to Claude's request but has a list of names it can't set: `Host`, `Content-Length`, `Transfer-Encoding`, `Connection`, `Keep-Alive`, `Upgrade`, `TE` and `Trailer`. The ban also covers every header whose name starts with `Proxy-`. The restriction applies to `bearer` credentials in a Claude Tag Bundle, managed with the Claude Tag API, a beta feature that only Claude Enterprise organizations can use.